**Q: I've used Claude Code for months and still pick effort by gut feeling. My admin asked me to justify my settings. Is there a method?**

Yes, and it is a short loop: start at the default level, watch what comes back, and adjust one level at a time. Effort controls how many resources the model spends, and the default is tuned for each model to the level where most tasks finish without overspending.

Unfinished work handed back early suggests going up a level and rerunning. Overthinking, longer response times, or more tasks identified than you assigned suggest going down. Running `/effort auto` returns you to the model default. Repeat the loop and you will know what level a task needs, and be able to explain why to a coworker or your admin.